When a workshop ends, facilitators at a consulting firm photograph the whiteboard. An intern then types out the scribbles so that the firm's notes tool, which was built for text alone, can summarize them.

Claude Sonnet 5.6 removes the retyping step. It accepts text and images as input, and visual understanding is one of its typical uses. The developer can send the whiteboard photos along with the written agenda and instructions in one request to `claude-sonnet-5-6` on the Claude API, within the model's 1M-token context window.

What comes back is text. A summary, a list of action items, or a written description of a sketched diagram all fit. A facilitator also asks for a tidied picture of the board, and that is outside what Claude Sonnet 5.6 returns, because its input and output are text and images in, text out.